**Q: If we choose in-app Google sign-in, what do my users actually see, and where does their token end up?**

Users click **Sign in with Google Cloud** in Claude Desktop and complete the sign-in in their browser with their own Google accounts. Claude Desktop stores each user's Google token on that user's device.

Behind the button is an OAuth client that you, the administrator, create in your Google Cloud project. This method is one way for Claude Desktop on 3P (Claude Desktop set up for third-party inference) to authenticate to Claude Models on Google Cloud (Anthropic managed). It suits organizations that don't want to install tools or distribute a credentials file. Every device needs Claude Desktop 19.28495.1 or later before you deploy it.